All that a translation agency wants is to run a newer model in its staff glossary tool without changing the Legacy zero data retention (Legacy ZDR) arrangement that its organization already has. The tool's maintainer assumes that he must sign whatever agreement shows up at the end of setup to get this.

He doesn't have to. On Claude Platform, the data retention exemption, which permits supported Covered Models (models that require data retention) under Legacy ZDR, doesn't depend on the Enterprise Frontier Safeguards (EFS) terms. Eligible organizations marked **Internal use** get it whether the terms are accepted or not.

The terms are for EFS, which is in beta, and for Enterprise Data Controls. An approved company that wants neither can mark the organization **Internal use** in the Verification Portal, finish without the terms, and accept them later. The exemption won't turn Legacy ZDR on, and it excludes organizations with HIPAA readiness turned on.